Screenshots and exported reports have piled up on an IT administrator's desktop, each one proof that some task was done. He also has an old request for such proof that nobody needs anymore. Which tools in Sprinto's Claude plugin relate to this?

The Sprinto plugin in the Claude marketplace calls this material evidence, and its description says it helps authorized organization users search and manage it. Three listed tools carry the word in their names:

```
action__ADD_MANUAL_EVIDENCE
action__ADD_MONITOR_CUSTOM_EVIDENCE
action__ARCHIVE_ORG_EVIDENCE_REQUEST
```

The names refer to adding manual evidence, adding custom evidence to a monitor, and archiving an organization evidence request, which matches his stale request. Because Anthropic does not control which tools Sprinto makes available, the listing advises using the plugin only if the developer is trusted.